**Q: I've used a few MCP integrations and like to see the tool surface before adding one. What does the Domino's India plugin expose to Claude?**

The Domino's India plugin, an India-only ordering MCP in the Claude marketplace, lists 15 tools:

```
browse-menu
get-applicable-promos
get-loyalty-menu
get-product-recommendations
get-recent-orders-for-reorder
get-saved-addresses
get-wallet-balance
initialize-shopping-cart
manage-auth-otp
manage-loyalty-enrollment
order-status
place-order
refresh-auth-token
resolve-delivery-store
track-live-order
```

Judging by their names, they span menu browsing, promotions, loyalty, recommendations, reordering, saved addresses, wallet balance, the cart, authentication, store lookup, and placing and tracking orders. Menu browsing and store lookup may work without sign-in, while all transactional and personal-data tools require a session authenticated by OTP (one-time password).